Hana builds an integration whose clients connect to an MCP server, run about five searches and hang up. Her shell loop that imitates twenty of them is fragile and produces no usable statistics.

Session churn in the MCP Inspector CLI replaces the loop. It makes each worker repeatedly connect, call and disconnect:

```bash
# 20 workers, each opening a fresh session for every 5 calls, for 30 s
mcp-inspector --cli https://example.com/mcp --method tools/call --tool-name search \
  --tool-arg query=mcp --load --load-concurrency 20 --load-duration 30 \
  --load-churn --load-churn-calls 5
```

`--load-concurrency 20` sets the number of workers and `--load-duration 30` the run time in seconds. `--load-churn` turns on the connect-and-disconnect cycle, and `--load-churn-calls 5` raises the calls per session from the default of `1`. The server must use HTTP or SSE, and the run can't also use `--load-connections`. Sessions rely on stored credentials, so any sign-in happens on the CLI's first connection.